Someone using Claude on the web or on mobile can use the desktop app's browser on one condition: Claude Desktop has to be online. On the desktop itself, the supported operating systems are macOS, Windows, and Linux, where Linux is marked beta. The feature with this availability is Claude's built-in browser, which Team and Enterprise organizations manage through their browser controls.